Managed Agents and the Agent SDK are examples of frameworks that a Claude application can run on, and a framework of this kind sets many latency levers itself. A latency lever is a change that can shorten the wait. Only some levers remain under the control of the application's code in that case, so a latency review should state which ones the code controls. The platform matters too, because the available levers differ from one platform to another.